**The `PostToolUse` hook event in Claude Code**

`PostToolUse` is the Claude Code hook event that runs immediately after a tool completes successfully. Its matcher filters on tool name and accepts the same values as the `PreToolUse` event, which runs before tool calls. One exception affects managed settings: in the main conversation, `PostToolUse` hooks defined there also run after some failed calls. Hooks of that kind should be written to handle both a successful call and a failed one.